The puzzle editor at a crossword publisher uploaded next season's clue-writing instructions for Claude without setting up a dedicated workspace, so they sit in the Default Workspace. She wonders whether colleagues on the sudoku team, whom nobody invited, can reach them.

They can, if their organization role allows API access. On Claude Platform, every such user and every service account can use the Default Workspace, on top of whichever workspaces they have been added to. Her upload is a custom Agent Skill, a folder of instructions, scripts and resources, and any API key with access to a workspace can read, use and delete all the custom Skills in it.

To keep the clue-writing Skill apart, she should place it in a workspace of its own and access it only with API keys scoped to that workspace.